**Q: `AlreadyMemberErrorDetails` doesn't exist anymore in the Anthropic Rust SDK. How am I supposed to detect an "already a member" error?**

Match on `error_code()` rather than `details()`. In version 0.2.0 of the Anthropic SDK for Rust (2026-12-16), a breaking change kept details only for the error codes that have any. `ErrorDetails` lost its variants for codes that come without data, and the types of those variants, `AlreadyMemberErrorDetails` among them, were removed. For such a code, `details()` returns `ErrorDetails::Unknown`. The `error_code()` method still returns an `ErrorCode` variant for each of those codes, so look for `ErrorCode::AlreadyMember` in your case.